A download target, the entry in `_meta["io.modelcontextprotocol/files"].downloads` that points Claude to a file, should come from a connector tool that is meant to hand over a file, such as an export tool. Return it in a result without `isError: true`, and make the tool safe to repeat. The target is defined by the MCP File Uploads and Downloads extension, which is experimental and may have breaking changes.